A team's customer-support agent began as a shell script shown at a planning meeting. Now the product must respond when the agent calls a tool, survive dropped connections, and avoid showing the same reply twice. Someone proposes extending the script.

The script uses the stream-before-send loop of Anthropic's `ant` CLI: it opens `ant beta:sessions:events stream` on a Claude Managed Agents (beta) session, sends a message, and prints events until the session goes idle. That loop suits interactive exploration and demos.

The new requirements belong in application code written with an Anthropic SDK. The SDK is the choice for reacting to `agent.tool_use` and `agent.custom_tool_use` events, reconnecting after drops, and deduplicating events against `events.list`. Typical calls there are `sessions.create()`, `events.stream()` and `events.send()`. The team can keep `ant` for defining and inspecting agents and environments, since both routes reach the same API.